**Q: Before restoring our self-hosted Claude Managed Agents database, I plan to scale the dispatcher to zero on Kubernetes. That kills all the sandboxes, so I'm done, correct?**

Not quite. Scaling each `cma-dispatcher` Deployment to 0 stops the component that starts sandboxes, but existing sandbox pods keep running. Stop each sandbox that you suspect as a separate action.

The dispatcher is also just one of three things to stop before the restore:

- your own workers
- the applications that call the server
- whatever starts sandboxes

On Kubernetes, that last item is every `cma-dispatcher` Deployment, scaled to 0. The Docker Compose equivalent is stopping the `sandbox` service. These stay stopped because the restore undoes later pauses, which you need to repeat first.